`enforcement.admin_access.type` appears in Claude Admin API IP allowlist responses (beta) while the allowlist is on. It shows where admins or owners can open the settings page to fix a bad write. `listed_addresses_only` limits them to addresses on the list. `any_address` permits any address if the page is available to the organization, and you should test that from outside the list before relying on it. A credential that can replace the list also works from a still-listed address. If neither route works, contact Anthropic support.